**`gen_ai` attributes on `anthropic.messages.tool_runner`**

Three `string` attributes describe the loop on the Anthropic SDK's `anthropic.messages.tool_runner` OpenTelemetry span, which covers a Messages tool runner loop. `gen_ai.operation.name` has the value `invoke_agent`. `gen_ai.request.model` holds the model of the first request in the loop. `gen_ai.output.type` is `json` when the requests set the output format to JSON, and the attribute is absent in every other case.